**I'm adapting Anthropic's orchestration mode example for the Claude API. I assumed that once the Workflow tool is in the request, the model is free to spawn subagents whenever it likes. Isn't it?**

Not according to the tool's instructions. `Workflow` is the example's custom tool for running subtasks as parallel agents, and its description makes it opt-in. Two situations permit a call: the user explicitly requests a workflow, or a system message confirms that orchestration mode (the session-level switch for default fan-out) is on. The rule is ordinary text inside the description string in the Python code:

```python
"Opt-in: only use this tool when the user explicitly asks for a workflow, or when a "
"system message confirms that orchestration mode is on.\n\n"
```

Having the tool available therefore doesn't count as permission to use it.